Editing an earlier message before resending a conversation to the Claude API changes the bytes near the start of the prompt. So does reordering a tool or formatting the current time into the system prompt. Any of these can invalidate the cache silently, and the request loses the latency and cost reduction it would have had. The rule behind this belongs to prompt caching, which only pays off when the prompt begins with exactly the same bytes as a recent request.